**Q: Our dependency bot wants to move Anthropic.Aws from 0.7.0 to 1.0.0 in our C# service. I assume 1.0 just means "stable now" and I can merge without looking?**

Look before you merge. Version 1.0.0 of Anthropic.Aws, the AWS package of the Anthropic C# SDK, was released on 2026-10-21 and added support for a new API version, 2026-10-21. Anthropic listed that addition as a feature and also marked it as a breaking change, meaning a change that can affect existing code. The release date and the API version are the same date, which is easy to misread: 1.0.0 is the package version, and 2026-10-21 names the API version that the package began to support. Treat the move from 0.7.0 to 1.0.0 as a breaking upgrade and test your service against it.